`event_deltas` are the token previews that let the Chat SDK × Claude Managed Agents quickstart stream its analyst's reply token by token. According to the quickstart's README in anthropics/claude-quickstarts, these previews are gated per organization while the 2026-07-01 Managed Agents update rolls out. An organization without the gate can still run the quickstart: everything works, and replies arrive whole instead of streaming.